US-only inference, requested on the Claude API with `inference_geo: "us"`, changes how quickly Priority Tier capacity is used. Priority Tier is the legacy prioritized tier for organizations with an existing tokens-per-minute commitment. On Claude 4.6 and later models, each input token and each output token of such a request draws down 1.1 tokens of capacity, in line with the 1.1x price of US-only inference on those models. Every other output token counts as 1 token.